**At what point is eligibility checked for customers of an open-ended Claude product, and does ZDR work differently from EFS?**

For a promptable offering, where end customers (your own customers) give Claude open-ended instructions and get open-ended output, each end customer has to be eligible for Enterprise Frontier Safeguards (EFS) when you first serve them with EFS. Zero data retention (ZDR), which this classification affects on certain models, follows the same rule for ZDR eligibility.

The requirement covers every end customer because a promptable offering gives them something close to general API access to Claude, and they decide what it's used for. Customers who aren't eligible can still be served with standard data retention and human review.